Two Tokio features, `macros` and `rt-multi-thread`, are switched on in the Rust quickstart for the Claude API, whose `main` function is asynchronous and marked `#[tokio::main]`. The runtime is added with `cargo add tokio --features macros,rt-multi-thread`. The code goes in `src/main.rs` and is started by `cargo run`. Tokio is one of two dependencies there; the other, which provides the Claude client, is the Anthropic Rust SDK, the `anthropic` crate.

```bash
cargo add tokio --features macros,rt-multi-thread
cargo add anthropic
cargo run
```